**Q: What's the model ID for moving from Claude Fable 5 to Claude Fable 5.2, and do my rate limits stay pooled like they are with 5.1?**

The new ID is `claude-fable-5-2`. In Python, the edit looks like this:

```python
model = "claude-fable-5"  # Before
model = "claude-fable-5-2"  # After
```

The limits aren't pooled. Claude Fable 5.1 and Claude Fable 5 share one rate limit, but Claude Fable 5.2 has a separate limit of its own. Look up your Claude Fable 5.2 rate limits before you send it production traffic. The name swap is also only one step of the migration, since Claude Fable 5.2 has breaking changes such as a 400 error on forced `tool_choice`.